Five choices determine when a rule in Anthropic's hookify plugin is triggered. A rule aimed at Bash tool commands uses `bash`. One aimed at the Edit, Write and MultiEdit tools uses `file`. The moment the agent wants to stop corresponds to `stop`, the submission of a user prompt corresponds to `prompt`, and `all` selects every event. The chosen value is written in the required `event` field of the hookify rule's YAML frontmatter.

```yaml
event: bash
```